**Fields removed from beta user profiles in Python SDK 2.18.0**

`trust_grants` (along with its type), `external_id` and `external_user_onboarded_at` were removed from beta user profiles in version 2.18.0 of the Anthropic Python SDK, dated 2026-12-07. Code that used them needs the replacements:

| Removed | Use instead |
|---|---|
| `trust_grants` | `programs` |
| `external_id` | `external_user_details.reference_id` |
| `external_user_onboarded_at` | `external_user_details.onboarded_at` |